**Allow public client flows for the local Microsoft 365 connector**

**Allow public client flows** must be set to **Yes** on the Entra app for the local Microsoft 365 connector in Claude Desktop on 3P. The control is under **Authentication**, on the **Settings** tab under **Web and SPA settings**, or under **Advanced settings** on older portals. Select **Save** after changing it. When it is No, brokered silent token acquisition fails with `AADSTS7000218`. To prevent device-code phishing, also apply a tenant Conditional Access policy that blocks the device-code authentication flow, scoped to All resources rather than to this registration.